**Why embedding the chunks takes a while**

Expect a wait when converting a report's chunks (its individual sections) into numerical vectors, because the conversion makes multiple API calls. This is the second of the five Retrieval-Augmented Generation (RAG) steps in Claude Academy's "Claude with Amazon Bedrock" course, and it leaves each chunk with a matching vector, known as an embedding. The Python version is a single list comprehension built around `generate_embedding`:

```python
embeddings = [generate_embedding(chunk) for chunk in chunks]
```